A developer who wants a per-`model` breakdown for a single project doesn't have to accept the range and tag-count caps that come with project grouping on Claude Platform. In the Usage and Cost Analytics API, those caps attach to requests that group by project, project tag, or both, and a request that merely filters escapes them. Selecting the project with `claude_project_ids[]`, or a tag value with `tags[claude_project][...]`, is filtering. The tag form places its key and value in the URL, where they can end up in request logs. Both filters are in beta under `analytics-usage-cost-2026-08-24`.